An organization gets 1 TB of total storage in the Claude Files API, and a printout of every file's ID, name and size shows what is using it. Two lines of Python produce that printout, given an `anthropic.Anthropic()` client and SDK 0.124.0 or later:

```python
for f in client.files.list():
    print(f"{f.id}: {f.filename} ({f.size_bytes} bytes)")
```

However many pages the listing spans, no manual paging code is needed. Iterating the result directly lets the SDK move across all pages by itself. The method doing the work is `client.files.list()`.